**The vendor's docs only give me a link like https://mcp.example.com/mcp. How do I hook that into Claude Code?**

A URL in the setup instructions tells you the MCP (Model Context Protocol) server is remote, meaning it doesn't run on your machine. For an `https://` address, use the HTTP transport:

```bash
claude mcp add --transport http example https://mcp.example.com/mcp
```

If the vendor also hands you an API key or token header, append it with `--header`, for example `--header "X-API-Key: your-key-here"`.

Some instructions say the endpoint uses SSE (Server-Sent Events), a deprecated transport. Claude Code v2.1.265 or later accepts the same HTTP command and switches to SSE when the server refuses HTTP. On earlier versions, or to connect over SSE directly, pass `--transport sse`.